`updateCostBasisStrategyByDate`, the TRES Finance mutation for changing cost basis strategy, replaces ALL strategy periods, the date-specific overrides of the default strategy. The tres-cost-basis skill in the TRES Finance plugin for Claude Code therefore tells Claude to fetch the existing periods before updating a period-based configuration, so that they are not overwritten by accident. The fetch uses this query:

```graphql
query GetCostBasisStrategyByDate {
  getCostBasisStrategyByDate {
    response {
      strategyPeriods { startDate endDate strategy }
      defaultStrategy
    }
  }
}
```